`sandbox.credentials.awsPairs` in Claude Code groups masked variables into one AWS credential, and two rules shape how the sandbox proxy uses a pair. The proxy can re-sign requests on the hosts listed in `injectHosts` of the access key ID's entry in `sandbox.credentials.envVars`. When the pair sets the optional `sessionTokenVar`, the proxy also sends the real session token as `x-amz-security-token` on the requests that it re-signs.